The audit-xls component, included in the Statement Auditor plugin in the Claude marketplace, audits a spreadsheet for formula accuracy, errors and common mistakes. Its scope is adjustable: it can cover a selected range, a single sheet or the entire model. An audit of the entire model includes financial-model integrity checks, and BS balance is one of those checks.